No Kubernetes cluster exists at a regional brewery, whose keg-tracking tools connect to Claude from a single Linux host running Docker Compose. The developer there wants to know which release is deployed and has been hunting for a chart version. With MCP tunnels in Claude Enterprise, Docker Compose users find their release another way: open the `.env` file in the deployment directory and match the image digests in it against the digests published for each release. A digest is the `sha256:` string that identifies an image. Release 3.0.0, dated December 15, 2026, shipped these two:

```text
tunnel-gateway  sha256:c146ff0fe686494319ef97252d598165e0ae04f75ab0be15b1639bb4db176593
tunnel-client   sha256:c2c8d7e0b49f5cd892d76e9912d87a7c543d929425637d7d2fa7a57d1444f94b
```

Finding those values in `.env` means the brewery runs 3.0.0. The command `helm list -n mcp-tunnel` serves installs made with `helm` instead.